The Zero Data Retention (ZDR) feature-lockdown policy for Claude Platform on AWS is a single IAM Deny statement that covers two actions on one workspace:

```json
{
  "Version": "2012-10-17",
  "Statement": [
    {
      "Effect": "Deny",
      "Action": [
        "aws-external-anthropic:CreateBatchInference",
        "aws-external-anthropic:CreateFile"
      ],
      "Resource": "arn:aws:aws-external-anthropic:us-west-2:123456789012:workspace/wrkspc_01AbCdEf23GhIj"
    }
  ]
}
```

It blocks batch creation and file upload in workspace `wrkspc_01AbCdEf23GhIj`, an example bound to `us-west-2` in account `123456789012`. Synchronous inference is untouched. Because the policy contains no Allow statement, it has to be attached alongside an Allow policy such as `AnthropicInferenceAccess`.